A backend developer named Tomás has a shell script that changes an existing workspace in his company's Anthropic organization by building HTTP requests by hand. He is moving the script into a Go service and is unsure which verb and path to use.

With the Anthropic Go SDK he can drop the hand-built request. `client.Organization.Workspaces.Update` takes a context, the workspace ID as a string, and an `anthropic.OrganizationWorkspaceUpdateParams` body. It sends a POST to /v1/organizations/workspaces/{workspace_id}, which is the same path that `Get` reads with GET. The method returns `(*anthropic.Workspace, error)`, so his service gets a typed workspace value back and has no raw response to parse.

```go
var body anthropic.OrganizationWorkspaceUpdateParams // set the changes here
workspace, err := client.Organization.Workspaces.Update(ctx, workspaceID, body)
if err != nil {
	return err
}
```